The `prompt` f-string in Anthropic's Python legal summarization example for Claude Opus 5.6 has a fixed order. An opening instruction comes first, then the `details_to_extract` list joined by newlines, then a format example, and the agreement text at the end.

```python
details_to_extract_str = "\n".join(details_to_extract)

prompt = f"""Summarize the following sublease agreement. Focus on these key aspects:

{details_to_extract_str}

Provide the summary in bullet points nested within the XML header for each section. For example:

<parties involved>
- Sublessor: [Name]
// Add more details as needed
</parties involved>

If any information is not explicitly stated in the document, note it as "Not specified". Do not preamble.

Sublease agreement text:
{text}
"""
```